**Resuming a paused script**

A script that Claude writes to call your tools can continue after a pause only in the code execution container where it started. Your loop therefore has to carry the container's ID from one Claude API request to the next during programmatic tool calling. Check each response message for a container, read its `id`, and send that value as the `container` parameter. In the Python below, `m` is the latest response and `extra` is the dict of keyword arguments unpacked into the following request.

```python
if m.container:
    extra["container"] = m.container.id  # sent as container=... next time
```